**Q: Does a teacher have to type "lesson plan" for `k12-lesson-plan-creation` to apply? My guess is that it also covers looser phrasing.**

Your guess is right. According to its description in Anthropic's anthropics/k12-teacher-skills repository, the skill triggers in two ways. Explicit requests count, such as asking for a lesson plan, mini-lesson, unit plan or daily plan. Implicit teacher intent counts too, and the description gives "I'm teaching long division to 5th graders" and "need to teach photosynthesis tomorrow" as examples.

What ties these cases together is the skill's core signal: the teacher needs new instructional content created. A message can carry that signal without naming any kind of document.